`client.beta.sessions.list()` is the Claude Managed Agents call that lists sessions, and it is TODO 1 in Anthropic's Deal Desk workshop (cwc-workshops repository). The starter README calls it the "smallest possible call". It goes in the `GET` handler of `app/api/sessions/route.ts`, asks for up to 30 sessions, and returns the page's `data` as JSON. The app's left rail polls this route, so sessions appear once it works.

```ts
export async function GET() {
  const page = await client.beta.sessions.list({ limit: 30 });
  return Response.json(page.data);
}
```